**The content scan does not run during the pre-connection check**

Files that the content scan cannot check produce no error when you test a Git marketplace before connecting it. The reason is scope: that test repeats only the content checks that open a synchronization and leaves scanning out entirely. An administrator in a Claude Enterprise organization should expect that an error-free plugin may still be skipped, or fail, during the actual synchronization. The test in question is marketplace validation, served by the Plugins API's `validate_repository` and `validate_archive` endpoints.